Amara built an MCP server for her company's deployment tool. Partway through a tool call it asks which environment to target, and she is debugging when those questions and answers pass through Claude Code.

In MCP, such a request for user input is called an elicitation, and Claude Code has a hook event on each side of it. `Elicitation` fires when an MCP server requests user input during a tool call. `ElicitationResult` fires after the user responds, before the response is sent back to the server. Hooks are commands that run at these events and receive JSON on stdin, so Amara logs both:

```json
{
  "hooks": {
    "Elicitation": [
      { "hooks": [{ "type": "command", "command": "jq -c . >> ~/elicitation.log" }] }
    ],
    "ElicitationResult": [
      { "hooks": [{ "type": "command", "command": "jq -c . >> ~/elicitation.log" }] }
    ]
  }
}
```